**I heard Claude Sonnet 5 counts tokens differently. Can I just multiply my old Claude Sonnet 4.6 limits by some number?**

There's a useful ballpark, though it isn't an exact constant. Claude Sonnet 5 has a new tokenizer that produces approximately 30 percent more tokens for the same text. The real increase depends on your content and the shape of your workload, so check it against your own outputs.

The practical risk is truncation. A reply that fit under a `max_tokens` value tuned for Claude Sonnet 4.6 might be cut off on Claude Sonnet 5 even when the text is equivalent. Scaling for the tokenizer also doesn't cover thinking: `max_tokens` limits thinking and response text combined, and Claude Sonnet 5 runs adaptive thinking on requests that omit the `thinking` field.